**Smaller additions in Anthropic Python SDK 2.18.0**

Version 2.18.0 of the Anthropic Python SDK, dated 2026-12-07, added the following names:

- `APIRequest.path` became available to middleware.
- `plugin_id` was added to organization skills analytics.
- `user_profile_ids` was added as a filter when listing workspaces.
- `storage_capacity_reached` was added as an error code on workspaces.

The eligibility list methods of beta user profiles also received typed errors in this release.